**Can my Enterprise Frontier Safeguards bucket live in a different AWS account?**

*We signed up for Claude Platform on AWS from one account, but our storage sits in another. The Connect storage dialog already shows the signup account's ID, so I assumed I'm stuck with it.*

That value is only a prefill. When you connect a customer-owned bucket for Enterprise Frontier Safeguards (EFS, in beta), the Claude Console's **Connect storage** dialog populates **AWS account ID** with the account you used to sign up. Replace it with the ID of your storage account, and you can create the bucket there.

Whichever account you pick, the bucket becomes available to workspaces once **Test setup** passes.